An electrician has linked her accounting ledger to Anthropic's Small Business plugin and assumes she must also connect her payments tool before seeing anything useful.

She does not have to. The `smb-onboard` skill's onboarding checklist runs the prove-value recipe, the first real run matched to a connector category, immediately after the first connector is live, and says not to wait for the second. With a ledger connected, that recipe is `cash-flow-snapshot`, so it runs now and the payments connection can follow.

The order changes for an owner whose connectors are already active when the session starts. Then the checklist has Claude run the recipe matched to the owner's primary headache before the seven-question interview begins.